The `customer-inquiry-intake` skill in the Claude for Manufacturing plugin returns a provisional bid/no-bid recommendation on an RFQ (request for quote) while questions to the customer are still open. When the answers arrive and flip that recommendation, the skill tells Claude to re-score and to "say plainly that it changed and why." The skill's stated reasoning is that a recommendation that silently reverses between readings is worse than either version.